Anthropic's pre-built finance agent roles, ten templates such as Pitch builder and KYC screener, can each run in two ways. One is as a plugin, an installable package of skills, subagents, and connectors, in Claude Cowork and the Microsoft 365 add-ins, for desktop use with a human in the loop. The other is via Claude Managed Agents, Anthropic's APIs for cloud-hosted agents, in the Claude Platform. According to Anthropic's guide for the financial industry, analysts stay in the loop either way, reviewing, iterating on, and approving the agent's outputs before anything moves downstream.